**`message_id` in Claude Code MessageDisplay hooks**

`message_id` is a UUID that Claude Code passes to a MessageDisplay hook, the hook that runs as assistant text streams to the screen in batches of lines. It identifies the assistant message being displayed, and every batch belonging to that message carries the same value. The field is not the API's `msg_…` id, which means it can't be matched against the message ids in the transcript.